**A Claude Desktop zip file import adds and replaces nothing**

The zip file import in Claude Desktop for Claude for Government brings data exported from another computer and adds it to what the new computer already has. It replaces nothing. When a skill, plugin, local MCP server, or memory note with the same name is already on the new computer, the existing one stays as it is.